The `message` event listener in the Zoom plugin's Web SDK Embedding guide for Claude runs in either the parent page or the Zoom iframe. It first compares `event.origin` with a trusted domain and returns early on a mismatch. Only then does it switch on the message's `type`.

```javascript
window.addEventListener('message', (event) => {
  // Verify origin
  if (event.origin !== 'https://trusted-domain.com') return;
  
  const { type, ...data } = event.data;
  
  switch (type) {
    case 'MEETING_STATUS':
      handleMeetingStatus(data);
      break;
    case 'LEAVE_MEETING':
      handleLeaveMeeting();
      break;
  }
});
```